**Q: Does Opus Growth do anything for search visibility, or just paid ads?**

It covers visibility as well. The Claude marketplace listing for Opus Growth says the plugin shows where a user stands on Google and in AI answers, and it names three things that it reports. The first is the user's Google rank. The second is keyword search volume. The third is whether ChatGPT cites the user. The first two relate to Google search, and the third is the part that deals with AI answers, where ChatGPT is the assistant that the listing names.